`external_key_id` and `user_profile_id` cannot be changed once set on an `anthropic_beta_workspace` resource in the Anthropic Terraform provider (public beta): a plan that changes either one fails. Using a different value means creating a new workspace, as another `anthropic_beta_workspace` resource, and moving over to it. A value not known until apply, such as the `id` of a resource that the same plan creates, passes the plan. If that value turns out to be different, the apply fails and the workspace stays as it is.